An esports tournament organizer wants Claude to collect match brackets from league websites. Its infrastructure lives on Google Cloud, and the project has stalled on one question: does picking the Google managed option over the Anthropic managed one cost the team any models?

For this job it does not. The job calls for the browser and computer use SDK toolsets, in beta in the Python and TypeScript SDKs. Claude Models on Google Cloud (Anthropic managed) and Claude Models on Google Cloud (Google managed) both offer them through the Messages API, with the same 14 models as the Claude API.

On either offering the team can choose Claude Haiku 5.5, Claude Sonnet 5, 5.5 or 5.6, Claude Opus 4.8, 5, 5.5 or 5.6, Claude Mythos 5, 5.1 or 5.2, or Claude Fable 5, 5.1 or 5.2. Model support for the toolsets gives no reason to prefer one offering.